`ANTHROPIC_LOG` is the environment variable that sets the log level of the Anthropic TypeScript SDK. It isn't the final word: when the client is created with a `logLevel` option, that option overrides the variable. With the client below, the SDK shows all log messages whatever `ANTHROPIC_LOG` contains.

```typescript
const client = new Anthropic({
  logLevel: "debug"
});
```

All of these messages are meant for debugging only. Their format and content may change from one release to another.